**Q: I've finished setting up a federated connection for Claude Tag. How do I know it actually works end to end?**

Test it with a real request. Go to one of the Slack channels where you applied the connection and ask Claude to make a small request to the connected system. Then look in two places: Claude's reply in the channel and the logs of the target system, whether that is your gateway, AWS, Google Cloud, or your authorization server. Run the test in a channel where the connection applies, because Federated agent access issues no identity token for Claude's requests until an admin has connected the system and applied the connection to that channel.